"It returned 200 and the array was empty, so we're fine," wrote a developer on a knitting-pattern assistant. She had altered `system` in a saved Claude Sonnet 5.5 chat and resent it to that model with the `thinking-binding-controls-2026-08-01` beta header and `prefix_mismatch_behavior` unset.

An empty `input_transformations` array proves nothing here. The experiment is meant to make a thinking block fail the prefix check, which compares `system`, `tools`, and earlier messages with what preceded the block originally. It has three possible readings:

* A 400 error saying `bound to a different conversation` is the error case.
* A 200 response with `thinking_mismatch_allowed` entries is the no-error case, and each entry names a failing block that reached Claude.
* A 200 response with an empty array means no block failed.

She should confirm that the chat holds a thinking block from Claude Sonnet 5.5 and rerun it. Any result describes that one request only.